Shoeboxes of handwritten recipe cards are the raw material for a service that turns them into printed family cookbooks. Its developer needs a model that can read faded, cramped handwriting in detailed photos and then write a very long manuscript.

Claude Opus 4.8 matched both needs when it launched on May 28, 2026. Anthropic described it at launch as its most capable model, and requests selected it with the model ID `claude-opus-4-8`.

For the manuscript, Claude Opus 4.8 allowed up to 128k output tokens. For the photos, it supported high-resolution image input of up to 2,576 pixels on the long edge. That image limit was the same as on Claude Opus 4.7, so a photo pipeline already sized for Opus 4.7 could keep its dimensions after the switch.